Roughly half an hour of admin effort, a few days of waiting while staff reply to three questions, and a final signature from the organization's leader: this is what a nonprofit on the Claude Team plan should plan for when writing its AI use policy. The estimate of about 30 minutes applies to Team and comes from the data-handling and AI use policy tutorial for nonprofits on Claude Academy.